**Older Team Chat documentation links in Rivet material**

Current Zoom documentation may route Team Chat pages differently from the links found in some Zoom Rivet docs and sample repositories. This mismatch is one of the drift items noted by the Rivet SDK skill, part of the partner-built Zoom plugin for Claude, when it validated the samples. The older Team Chat doc paths that the skill points to are the ones identified by `team-chat-apps`.